A developer generating long technical manuals in Python wants as much output as possible from one simple call that waits and returns the whole text. The open question is how high the output limit can go before the code has to receive the answer piece by piece.

The Anthropic Python SDK requires streaming for `max_tokens` values above roughly 21k. The `max_tokens` parameter is the limit on response length set in a Claude Messages API request. A value of 20000 stays under the threshold, so a non-streaming call works:

```python
client = anthropic.Anthropic()
response = client.messages.create(
    model="claude-opus-5-6",
    max_tokens=20000,
    messages=[{"role": "user", "content": "Write the installation manual"}],
)
```

If a manual needs a limit above about 21k, the developer has to switch that request to streaming. A response that reaches the chosen limit ends with `stop_reason` set to `max_tokens`.